Trainers at a barista academy want to see the tips that their menu-costing agent gets from a second model, so trainees can learn from them. The developer plans to pick whichever guiding model returns readable text. The agent runs on `claude-sonnet-5-6`.

In Claude Managed Agents (beta), the guiding model is the advisor, and the agent's own model limits the choice. A plaintext advisor, one whose advice the client can read, such as `claude-opus-4-8`, is valid only when the agent is on `claude-opus-4-8` or below.

These agents pair only with redacted advisors, whose advice the client sees as `[{"type": "redacted"}]`:

- Claude Opus 5 and later
- Claude Sonnet 5.5 and later
- Claude Fable 5.1 and Claude Fable 5.2
- Claude Mythos 5.1 and Claude Mythos 5.2

Claude Sonnet 5.6 falls in that list. Showing the tips would require moving the agent itself to `claude-opus-4-8` or below.